Compaction on demand, a beta feature of the Claude API, puts timing in the developer's hands: compaction happens when the developer sends a request for it. The code to write is a compaction loop, which asks for the summary and swaps it into the history. On later requests the returned block is placed first in `messages`, and the messages it summarizes are no longer sent.